Short tasks that finish in one Claude API request feel a fixed overhead most when an advisor model is made available: roughly 1,000 extra prompt tokens, billed whether or not any consultation happens. Agent loops with many turns are affected less if prompt caching is on, since every request after the first reads those tokens at the cache-read price. The tokens are the definition of the beta advisor tool.